Imagine a Claude Managed Agents agent that needs current stock levels which only the developer's own app can report. The app has to receive the call and answer it with handler code that the developer writes. On the agent's side, the capability is described by a name, a description and an input schema. This arrangement is a custom tool, and it should be used only in cases where the developer's app must answer the calls.